`/review-commerce-agent` leaves the choice of what to convert with you. Aimed at teams that already run a commerce agent, it maps that agent and then compares it with the reference, which is Claude for commerce, Anthropic's open-source blueprint for shopping and merchant agents. From there, the team selects parts, and the command converts those it picked. It is one of four commands in the Claude Code plugin that ships with the blueprint.